**I remember reading that Anthropic's TypeScript SDK added browser support back in August 2023, in 0.6.0. Is that right? I'm writing up our upgrade history.**

Not quite, because two separate changes are easy to mix up. Version 0.6.0 of the Anthropic TypeScript SDK, released on 2023-08-12, made the client detect browser usage, so that it could recognize when it was being used in a browser. Detection is all that release listed on the subject. Client support for browser usage was a later feature, which came in version 0.27.0 on 2024-08-21. For your history, record browser detection under 0.6.0 in August 2023 and browser support under 0.27.0 about a year afterward.